`ooxml.md` is a reference file of about 600 lines that accompanies the docx skill, one of the example Skills in Anthropic's November 19, 2025 article on creating them. It covers the Document library API and the XML patterns for directly editing document files. The skill labels reading it "MANDATORY - READ ENTIRE FILE" before Claude edits a document and adds "NEVER set any range limits when reading this file." When Claude is redlining, meaning making tracked changes for review, it is told to pay special attention to the parts titled "Document Library" and "Tracked Change Patterns".